**How to annotate list results from the Anthropic Python SDK's beta organization resources**

List methods for organization analytics, rate limits and spend limits return a generic container with an item type in brackets. Work out an annotation in two steps.

**Step 1: pick the container.** Ask whether the call is one of the usage or cost methods under `client.beta.organization.analytics`. Those are `usage`, `cost`, `usage_report`, `user_usage_report`, `cost_report` and `user_cost_report`, and their container is `SyncReportPageCursor`. Any other analytics call uses `SyncPageCursor`, which covers summaries, users, projects, chat projects, connectors, plugins, skills and artifacts.

**Step 2: pick the item type.** For connectors, plugins, skills and artifacts, the type is the singular noun placed between `BetaAnalytics` and `Activity`. In this code, `client` is the SDK client and `params` holds keyword arguments for the call.

```python
analytics = client.beta.organization.analytics

analytics.connectors.list(**params)  # SyncPageCursor[BetaAnalyticsConnectorActivity]
analytics.plugins.list(**params)     # SyncPageCursor[BetaAnalyticsPluginActivity]
analytics.skills.list(**params)      # SyncPageCursor[BetaAnalyticsSkillActivity]
analytics.artifacts.list(**params)   # SyncPageCursor[BetaAnalyticsArtifactActivity]
```

The four requests are GETs to /v1/organizations/analytics/connectors, /v1/organizations/analytics/plugins, /v1/organizations/analytics/skills and /v1/organizations/analytics/artifacts.

**Outside analytics, look at each method.** Money-related calls do not all use the report container. `client.beta.organization.spend_limits.effective.list(**params)`, a GET on /v1/organizations/spend_limits/effective, returns `SyncPageCursor[BetaSpendSummary]`, and `client.beta.organization.spend_limits.list(**params)` returns `SyncPageCursor[BetaSpendLimit]`. The organization's rate limits use that container as well: `client.beta.organization.rate_limits.list(**params)`, the sole method on its resource, sends GET /v1/organizations/rate_limits and returns `SyncPageCursor[BetaOrganizationRateLimit]`.